A connector developer who would rather create Claude's OAuth client personally can do so in their authorization server and hand the client ID and secret to Anthropic through the developer portal. The sign-in keeps its consent step: people connecting the remote MCP server see the developer's standard OAuth consent screen. Anthropic's use of the ID and secret is limited to exchanging tokens for users who have consented. This arrangement is called Anthropic-held client credentials, with the type name `oauth_anthropic_creds`.